A developer who finds a bug in the TypeScript Claude Agent SDK (`@anthropic-ai/claude-agent-sdk`), or who wants a feature that it lacks, tells Anthropic by opening a GitHub issue. Bug reports and feature requests go to the same place, the issue tracker of the GitHub repository named `anthropics/claude-agent-sdk-typescript`.